**Claude Code said my plugin installed successfully, yet it's not working. I assumed a successful install meant no errors. Is there somewhere problems get reported afterward?**

Yes. An install can succeed while the plugin's skills, hooks, or servers still do nothing, and the place to look is the **Errors** tab. Type `/plugin` inside a Claude Code session to open the interactive plugin panel, then switch to **Errors**. It sits in the same panel as the **Installed** tab.

Every entry on that tab has two parts: the error message itself and a guidance line paired with it. Read both. Most of the messages you'll meet for an installed plugin that isn't working come from this tab.